Web fetch on Microsoft Foundry is offered through the Messages API for all models. The tool, `web_fetch`, lets Claude retrieve the full content of specified webpages and PDF documents. Both kinds of Foundry deployment have it: those hosted on Azure, which support only the `web_fetch_20250910` version, and those hosted on Anthropic. The Messages API is the only API listed for web fetch on Foundry. Managed Agents is listed for the tool on the Claude API, Claude Platform on AWS, and Claude Models on Google Cloud (Anthropic managed).